Downstream jobs at a karaoke-lyrics service expect the daily series that the legacy Usage and Cost API produced, so a developer writes an adapter over the Usage and Cost Analytics API (beta). The request keeps the old `group_by[]`, asks for daily buckets, uses the largest page size and sorts by time:

```bash
curl --globoff "https://api.anthropic.com/v1/organizations/analytics/usage?\
starting_at=2026-09-01T00:00:00Z&\
ending_at=2026-09-15T00:00:00Z&\
time_bucket_width=1d&\
group_by[]=model&\
limit=1000&\
order_by=time&order=asc" \
  -H "anthropic-version: 2026-10-21" \
  -H "anthropic-beta: analytics-usage-cost-2026-08-24" \
  -H "x-api-key: $ANTHROPIC_API_KEY"
```

After paging through all results, the adapter groups rows by `starting_at` to rebuild one entry per day. Days without usage have no rows, so it fills those gaps with zeros. Recent days are the exception and should stay unfilled: data typically refreshes within 4 hours but can take up to 24, and a missing recent day may just be waiting for its data.